**Q: Could someone post the whole sequence, start to finish, for `claude-opus-5-6` using tools from an MCP server launched as a local command? Python, async.**

Open the stdio transport, wrap it in an MCP (Model Context Protocol) `ClientSession`, initialize it and list its tools. Then convert each tool with `async_mcp_tool` and pass them to the Anthropic Python SDK's beta tool runner, which handles tool execution. `until_done()` gives you the final message.

```python
from anthropic.lib.tools.mcp import async_mcp_tool
from mcp import ClientSession
from mcp.client.stdio import StdioServerParameters, stdio_client

client = AsyncAnthropic()

async def main() -> None:
    params = StdioServerParameters(command="mcp-server")
    async with stdio_client(params) as (read, write):
        async with ClientSession(read, write) as mcp_client:
            await mcp_client.initialize()
            tools_result = await mcp_client.list_tools()
            runner = client.beta.messages.tool_runner(
                model="claude-opus-5-6",
                max_tokens=1024,
                messages=[{"role": "user", "content": "List the tools you can call."}],
                tools=[async_mcp_tool(tool, mcp_client) for tool in tools_result.tools],
            )
            final_message = await runner.until_done()
            print(final_message)

asyncio.run(main())
```

Install the helpers with `pip install "anthropic[mcp]"` on Python 3.10 or later.